**Q: Which request of a message thread should carry the wait tool definition for async tools?**

The create request, the one with `"thread": {"type": "create"}`. On a Messages API message thread (beta), a continue request sends only the new messages and can't send `tools`; including `tools` or `system` there, even as `null`, returns a 400. The wait tool that async tool conversations use therefore has to be declared up front with your other tools, even if no async call has started yet. In the Python SDK:

```python
reply = client.beta.messages.create(
    model="claude-opus-5-6", max_tokens=16000,
    system=SYSTEM,
    tools=TOOLS,  # your tool definitions, wait tool included
    messages=history + new_messages,
    thread={"type": "create"},
    betas=["message-threads-2026-08-12"],
)
```

A replay is also a create request, so it carries the same tool list.